`cast_to=httpx2.Response` is the argument that appears in an undocumented POST request made with `client.post` in the Anthropic Python SDK. `httpx2` is the HTTP library that the SDK sends requests with, and it has to be imported so the class can be named. The path is the first argument, `body` carries the payload, and the result is read with `response.json()`. Here `/foo` and `my_param` are placeholders.

```python
import httpx2
from anthropic import Anthropic

client = Anthropic()

response = client.post(
    "/foo",
    cast_to=httpx2.Response,
    body={"my_param": True},
)

print(response.json())
```